After five trial runs of her library's Claude-based book recommendation helper, Amara found two odd cases: a blank request and a request naming an author instead of a genre. She added a sentence to the prompt for each one and now considers it finished.

Her routine beats a single test, but it has a known limit. Testing a Claude prompt a few times and tweaking it for a corner case or two still leaves the application vulnerable, because users often behave in very unexpected ways that the developer has not considered. Amara fixed the two cases she happened to find, and patrons will bring others. To go further, she can use prompt evaluation: running the prompt through an evaluation pipeline that scores it automatically across a wide range of scenarios, then iterating on that objective data instead of patching cases one at a time.